New projects that an organization's members start from the Claude Design home screen can follow the organization's own design system (its colors, typography, components, and layout patterns) rather than the default. The switch happens after the design system is published. In standalone Claude Design at claude.ai/design, the control that shares it with the team this way is the design system's "Published" toggle.